**Exact string match on the thinking-signature error keeps missing**

*My handler compares the Claude API error text to the "bound to a different conversation" message verbatim. On Claude Opus 5.6 the real text is longer. What's being appended?*

Up to two further sentences can accompany that 400, which signals that the system prompt, tools or an earlier message changed after a thinking block was produced. One names the beta header, and it appears when your request didn't send that header; the beta behind the suggested `prefix_mismatch_behavior` setting is `thinking-binding-controls-2026-08-01`. The other is optional and names the first message that changed.

Look for the "bound to a different conversation" sentence inside the message instead of comparing whole strings. When the changed message is named, log it, because it shows where your code edited history.